After a company reports a quarter, the forward estimates in an earnings update are revised to reflect those results. Readers are shown the previous numbers and the revised numbers in a clear old-versus-new comparison, along with an account of what moved and the reason it moved. Claude is given these three instructions by earnings-analysis, an equity research skill in Anthropic's GitHub repository anthropics/financial-services.